Suppose a Claude prompt contains a block that looks useless, and the developer wants evidence on whether it matters. Running the eval on just two configurations settles it inexpensively: the cleaned opener alone, and that opener with the block included. When this was measured for a forced-reasoning ritual, cost differed by no more than 2% and the quality gate showed an exact tie, so the block did nothing the test was able to detect. The method is a two-cell ablation.